**Decision Guide: Which Zoom MCP Tool Fits the Request?**

The partner-built Zoom plugin in Anthropic's knowledge-work-plugins GitHub repository contains a zoom-mcp skill whose transcript-retrieval example matches user needs to tools on the Zoom MCP server. The questions below follow its guidance.

**Is the Zoom MCP server the right place to start?** According to the skill, it is when the aim is one of these: to search what meetings contained, to retrieve assets linked to a meeting, or to fetch recording-oriented resources after the meeting.

**Is the user searching by topic or by what was discussed?** Run `search_meetings`, then `get_meeting_assets`. This sequence is the skill's Path 1, named semantic search and meeting assets.

**Does the user want to inspect everything linked to a meeting?** The preferred tool is `get_meeting_assets`.

**Does the user want recordings listed by user or date?** The preferred tool is `recordings_list`.

**Does the user need recording-oriented resources for one specific meeting?** The preferred tool is `get_recording_resource`. When it follows `recordings_list`, the two calls form Path 2, named recording-oriented retrieval.

| Request | Tool or sequence |
|---|---|
| Topic, or what was discussed | `search_meetings` → `get_meeting_assets` |
| All meeting-linked assets | `get_meeting_assets` |
| Recordings by user or date | `recordings_list` |
| One meeting's recording resources | `get_recording_resource` |

**Did a search turn out to be the wrong starting point?** The skill allows for moving between the paths. When search results are sparse or of low quality and the user is really asking for post-meeting recording content, it advises falling back to `recordings_list`.